**Demoting a membership admin by API call: possible?**

*Claude Enterprise. She's moving teams and should become an ordinary user, and her replacement should take over. I have an Admin API key with `write:members`.*

Neither half of that handover can be done through the Admin API. A member who holds an administrative role, such as owner or membership admin, cannot be modified or removed by the API, so the demotion is out of reach. The promotion is too: invite creation and role updates accept only two roles, `user` and `managed`.

Administrative roles are assigned in claude.ai organization settings (https://claude.ai/admin-settings), so handle the role change there. Your key remains useful for inviting, updating and removing members who hold no administrative role.